A sales rep often starts Claude Cowork web tasks from his phone between client visits. He wants to know what has to be running back at his desk.

It depends on his **Preferred browser**, set in the Claude Desktop app under **Settings > Cowork**. If he prefers the built-in browser, which lives inside Claude Desktop, tasks started on web or mobile use the browser in his desktop app as long as the app is open and online.

If he prefers Claude in Chrome, the extension that works in his own Chrome browser, tasks on web or mobile use the extension directly. His session needs to be connected to a desktop, but the Claude Desktop app doesn't have to be open. For a rep who habitually quits the app, choosing "Chrome (Claude in Chrome)" fits better.